**Doesn't Claude have to write out every quote it cites?**

*My old setup prompted for direct quotes and they ate output tokens. I figure the built-in feature bills the same way, twice if I keep the history.*

The Claude API citations feature works differently. Internally, the model emits citations in a standardized format, and those are then parsed into the cited text and the document location indices. The `cited_text` field that you see is supplied for convenience and does not count toward output tokens. It is not counted toward input tokens either when you pass it back in later turns of the conversation. Moving off prompted quotes might therefore save money. Enabling citations does add a slight increase in input tokens.